Grace uses Claude Code cloud sessions with several connectors and one MCP server of her own, a server that gives Claude tools. She wants the connectors' tool lists reused after a session restarts. She also notices that her own server connects at startup each time.

The relevant variable is `MCP_DISCOVERY_CACHE`, whose behavior in cloud sessions changed with Claude Code 2.1.285 on September 29, 2026:

```text
MCP_DISCOVERY_CACHE=1
```

When it is set in the cloud environment's variables, rather than in a settings file, it reuses the connectors' tool lists after a session restart. Other MCP servers are no longer cached and connect at startup.

Grace adds the line to her cloud environment's variables, not to a settings file. Her connectors' tool lists are then reused, while her own server connecting at startup is the expected behavior.